A paralegal supporting a hospital's legal department is about to record the team's first employee absence. Nobody has set up a file for these records yet, and she asks whether she must build one by hand and where it should live.

She doesn't need to create anything. The log-leave skill, part of the employment-legal plugin in Anthropic's claude-for-legal repository, writes each new leave entry to this path:

```
~/.claude/plugins/config/claude-for-legal/employment-legal/leave-register.yaml
```

If that file doesn't exist, the skill tells Claude to create it. The entry follows the leave register format from the leave-tracker agent, so she doesn't have to choose a layout. After she runs `/employment-legal:log-leave` and gives the details, the record appears in `leave-register.yaml` at that location, and the leaves she logs later are written to the same file.